**Restoring hosts after their first host was removed (Claude Enterprise MCP tunnel)**

*To make room for a CA, I removed an install, and now those machines have no first host left. Do I need a whole new tunnel?*

You keep the tunnel that you have. Get new tokens first. Then set up a Docker Compose host with the same tunnel and the same routes, and skip the step named **Create a tunnel and its tokens**.

In the ordinary case, a removed install returns by adding the cluster or by adding each host. Either way, don't reuse a certificate authority (CA) that was revoked. If the tunnel's other CA still needs replacing, add the install back only after that procedure's last step.